**I learn best by poking at working code. Does the webapp-testing skill come with any sample scripts I could look at?**

Yes. The webapp-testing skill in Anthropic's anthropics/skills GitHub repository has an `examples/` folder with three reference scripts that show common patterns.

`element_discovery.py` covers discovering buttons, links and inputs on a page. `static_html_automation.py` shows how to use file:// URLs for local HTML. `console_logging.py` demonstrates capturing console logs during automation.

These examples are separate from the skill's helper, `scripts/with_server.py`, which manages server lifecycle and which Claude is told to run with `--help` first and call as a black box.